A litigation support analyst handles several matters at once. On Monday morning he wants a report through Claude, and he needs to know how to make sure the work lands on the right matter before anything is run.

The Epiq Discover tools in the Claude marketplace, which connect to the Epiq Discover eDiscovery platform, have a stated workflow for this: resolve the project first, then act. Two tools handle the first step, `list_projects` and `set_active_project`. For the analyst the order is:

1. `list_projects`, to find the project for the matter.
2. `set_active_project`, to make it the active one.
3. The action itself, such as `generate_report`.

He can refer to the project by name, since the tools accept project names and resolve them server-side. If the name is ambiguous, the candidate list is returned.